Twenty-one tools, all sharing the `nevis_` prefix, divide into five for clients, five for notes, five for tasks, four for comments and two for users. The user pair consists of `nevis_get_current_user` and `nevis_list_users`. This is the full tool list of the Nevis MCP connector, the Claude marketplace listing from Nevis, which describes itself as "the AI platform for wealth management."